Everything looks healthy from where Sven sits. He develops an MCP server for a weather-data startup, and his OAuth logs show the access token being issued each time he signs in. Claude, however, still fails to connect the server as a connector, and he has run out of settings to change.

When the OAuth flow completes successfully on the developer's server but the connection still fails, the next step is a GitHub issue at `https://github.com/anthropics/claude-ai-mcp/issues`. Sven includes two things. The first is the `ofid_` reference ID, which he gets by reproducing the failure and copying the `ofid_` value from the error URL. The second is the set of timestamps from his server's OAuth logs, covering the attempt in which the token was issued.